"Where is the real definition of a ticket, and where are its allowed priority values?" A backend developer asks this while reading the Canopy build plan, `prompts/canopy/BUILD_PLAN.md`, in Anthropic's archived repository anthropics/riv2025-long-horizon-coding-agent-demo. Canopy is the JIRA-like app that the plan specifies.

The plan's field lists are only human-readable context. The canonical type definitions are Zod schemas in `shared/src/schemas/`, and four entities point to these files:

```
issue.ts    CreateIssueSchema, UpdateIssueSchema, IssueSchema, BulkUpdateIssuesSchema
sprint.ts   CreateSprintSchema, UpdateSprintSchema, SprintSchema
board.ts    BoardSchema, BoardColumnSchema, UpdateBoardSchema
comment.ts  CreateCommentSchema, CommentSchema
```

The priority values are elsewhere. The enums `IssueType`, `Priority`, `SprintStatus` and `StatusCategory` live in `common.ts`. The plan tells whoever writes the code to import types from `@canopy/shared` and never redefine them, because frontend and backend both take their types from that shared package.